After rotating integrations, a freight-quoting company wants to see only the changes that one old import job made to its agent's saved carrier notes. The developer planned to download the whole change history and sift through it locally.

The listing call for memory versions in Claude Managed Agents memory stores (public beta) narrows the results itself. A memory version is the immutable snapshot created whenever a stored text file is mutated. Results arrive newest-first and paginated, and the filters are `memory_id`, `operation`, `session_id`, `api_key_id`, `created_at_gte` and `created_at_lte`. Since the import job used its own API key, `api_key_id` fits. In the Python SDK:

```python
for v in client.beta.memory_stores.memory_versions.list(
    store.id, api_key_id=key_id, view="full"
):
    print(v.id, v.operation, v.content)
```

By default the list returns metadata only. Passing `view="full"` includes `content`, which is worth doing when the text itself needs reading.